Sometimes one browser action in a driver is best built on top of another, such as a member that reuses the driver's click logic. In the Anthropic TypeScript SDK's beta browser toolset (`browser_toolset_20260801`), the way to do this is a plain call to the other member's method, as shown below. Two entry points are off limits at that point because they would end up waiting on themselves: `run` and `toolResult`.

```ts
// inside another member of the driver
await this.left_click(ctx, clickInput);
```